**Stop Work error codes**

`claude_code_key_creator_not_member` and `organization_on_hold` are two error codes that the Claude API's beta Stop Work endpoint can return when asked to stop a work item in a self-hosted environment. Both come with HTTP status 400. Each code is the value of `error.details.error_code` in the response body. Like any other method, Stop Work can also return the API's general HTTP errors.